# Design note: controlling web fetch volume on self-hosted Claude Managed Agents

**Context.** A documentation assistant runs on a self-hosted Claude Managed Agents server and reads many pages with the `web_fetch` tool. The team wants to understand what fetching costs and which controls exist.

**What a fetch costs.** Each fetch adds a model request, and the inference provider bills for it. An agent that opens ten pages adds ten such requests.

**Limiting page size.** The server setting `web_tools.max_content_tokens` caps how many tokens of each fetched page the model reads. The limit is per page. It does not set how many pages an agent fetches, so the extra request for each fetch remains.

**Scope of the setting.** `web_tools.max_content_tokens` is one of three server-wide limits, alongside `web_tools.allowed_domains` and `web_tools.blocked_domains`. All three cover every agent on the server after the change is applied. Adding any one of them turns web tools on as well, so a server that sets only the token limit has web tools enabled.

**Limiting destinations.** The assistant needs a few known sites, which makes `web_tools.allowed_domains` the fit: it confines agents to the listed domains plus their subdomains. The alternative, `web_tools.blocked_domains`, shuts out named domains. Using both at once is not possible.

**Gating individual actions.** A Claude Managed Agents permission policy can require approval before an agent fetches a page or runs a search.

**Decision.** The team sets `web_tools.max_content_tokens` and `web_tools.allowed_domains` on the server, and adds a permission policy for agents whose fetches should be approved first.